Before a partners' meeting, Imani, who runs a landscaping firm, gets a message with a total for last month's unpaid work. She plans to say that figure out loud to her co-owners and wants to be sure it's right. Her old habit was to rebuild such totals by hand.

The message came from Claude Duet (research preview), a proactive agent that works from her Claude account and connected apps. Whenever Claude Duet gives a number or a summary, it also names where that information came from: the email, the file, or the spreadsheet. Imani's next step is to open the item it named and compare it with the figure she was given.

The check matters because Claude Duet can get things wrong during the research preview. The same routine applies to a summary of a long email thread: open the original and confirm it.